Seven areas, levels running from Associate to Principal, and competencies that apply to some roles but not others: that was the performance review spreadsheet Jamf's engineers had to navigate on their own for self-evaluations. To replace the solo effort with a guided conversation, the engineering team built a tool that collects three inputs (name, level and role type) and uses them to assemble a personalized checklist of competencies. The tool is a skill in Claude Cowork, as Jamf's Nick Benyo explained to Anthropic.